A new check was added to the tests for a Claude-powered meal-kit delivery chatbot: did the reply mention the correct cutoff day? The developer wants it shown as a column and plans to call it "Correct cutoff day mentioned (share of replies)".

In the `/claude-api build-eval` layout, the report learns which columns to draw from the `metrics` list in `.claude/hillclimb/<flow>/_state.json`, where metric ids and their labels are declared. The new id goes there, and the runner then fills it in on each case's `grade`.

The planned name is too long. Each `label` should be at most 14 characters, because the full viewer's legend has limited width and truncates with an ellipsis. "Cutoff day" fits. The qualifier about the share of replies, along with any units and definitions, goes in `metrics.md`.